A small payroll software team has a chat bot with approve and reject buttons and needs the Python code behind each one. For Claude Managed Agents (beta), both buttons send a `user.tool_confirmation` event, the reply to a tool call paused for approval. The session ID is the first argument, and `tool_use_id` is the ID of the paused call's event.

```python
client.beta.sessions.events.send(
    "sesn_011CZkZAtmR3yMPDzynEDxu7",
    events=[
        {
            "type": "user.tool_confirmation",
            "tool_use_id": "sevt_011CZkZcNqT9bT4Xuw6Zr3Mo",
            "result": "deny",
            "deny_message": "Use the test ledger for this run.",
        },
    ],
)
```

That is the reject button, with `deny_message` telling the agent why. The approve button sends an identical event with `"result": "allow"` and leaves `deny_message` out. Both apply only to calls whose `evaluated_permission` is `ask`, as the API answers other confirmations with a 400 error.